**My client quits whenever the agent goes idle (Claude Managed Agents)**

A client that disconnects the moment an agent stops working has an exit rule that is too broad. In Claude Managed Agents, where Anthropic hosts the agent loop and each run is a session, idleness comes with a reason, and one reason means that the client must go on reading events. The fix is to inspect `stop_reason` on each `session.status_idle` event, continue when the value is `requires_action`, and break out of the loop for everything else.